The `messages` list in a Claude Messages API tool loop with progress updates (Claude's notes between tool calls; the display setting is in beta) gains two turns per step. First comes Claude's earlier response as a whole assistant turn, including any thinking blocks. Next is a user turn with a `tool_result` block, whose `tool_use_id` equals the `id` of the `tool_use` block. In Python:

```python
tool_use_id = "toolu_01D7FLrfh4GYq7yT1ULFeyMV"

messages = [
    {"role": "user", "content": "Logins fail after an hour. Find out why."},
    # The whole earlier response, with any thinking blocks
    {
        "role": "assistant",
        "content": [
            {
                "type": "tool_use",
                "id": tool_use_id,
                "name": "read_file",
                "input": {"path": "auth.py"},
            }
        ],
    },
    {
        "role": "user",
        "content": [
            {
                "type": "tool_result",
                "tool_use_id": tool_use_id,
                "content": "from session import retry  # tokens last 3600s",
            }
        ],
    },
]
```